**What are the rules for naming an external key?**

*I'd like to give our external key config a nicer label so the team can recognize it. Is there a character limit, and can I send an empty string?*

Use the `display_name` body parameter of the Claude API's Update External Key endpoint, `POST /v1/organizations/external_keys/{external_key_id}`. It holds a human-friendly display name for the CMEK external key config. The parameter is optional, and its type is string or null.

When you send a string, it must be between 1 and 255 characters long, so an empty string falls below the minimum. A valid body would be:

```json
{"display_name": "prod-us-key"}
```

Leave the parameter out and the current name stays as it is. Renaming works even after workspaces have attached to the config.